**Checklist: a first afternoon on Claude Platform**

Two friends enter a weekend hackathon with an idea for a board-game rules assistant, and neither has called the Claude API before. They can work through the following steps in order.

1. **Settle the three starting choices.** Building with Claude begins with choosing a model, picking how you will build, and installing an SDK. The starting page for these steps is https://platform.claude.com/docs/en/home.

2. **Give the model choice some structure.** The Choosing a model guide, at https://platform.claude.com/docs/en/about-claude/models/choosing-a-model, has you establish criteria first and then pick the Claude model that suits the use case. If you remain unsure, Anthropic suggests starting with Claude Opus 5.6 (API ID `claude-opus-5-6`) for most workloads. An organization that uses zero data retention should check the data retention requirements before choosing that model.

3. **Draft the prompt in a browser.** The Claude Console at https://platform.claude.com/ lets you craft and test prompts directly in the browser. One teammate can refine the assistant's instructions there while the other installs the SDK.

4. **Send one real request.** The Quickstart, at platform.claude.com/docs/en/get-started, teaches you to make your first Claude API call in minutes.

5. **Know where to turn when you are stuck.** Questions can go to the support team at support.claude.com or to the Discord community at anthropic.com/discord.

A third friend who only wants to talk with Claude about a disputed rule can skip the developer steps. The place to chat with Claude is claude.ai.